A `.spec.replicas` conflict has its own documented fix, which is the one to follow if Helm reports a conflict while you restart stopped, autoscaled servers of self-hosted Claude Managed Agents on Kubernetes. The restart uses two `helm upgrade` runs: one with `--set server.autoscaling.enabled=false --set server.replicas=2`, then one without those overrides when the servers are ready. That last run restores autoscaling, and the server count dips to one for a brief time as it does.